**One team, several languages, one set of file calls**

A veterinary booking company has a Python back end, a Go worker and a PHP admin panel. All three need to hand Claude stored documents, and copied snippets keep breaking because the method paths differ.

The Files API stores a file once and returns a `file_id` for reuse. Anthropic's SDKs expose it in two namespaces. The stable namespace covers ordinary use, and the beta namespace is for Files features still in beta.

| SDK | Stable | Beta |
| --- | --- | --- |
| Python, TypeScript, Ruby | `client.files` | `client.beta.files` |
| C#, Go | `client.Files` | `client.Beta.Files` |
| Java, Rust | `client.files()` | `client.beta().files()` |
| PHP | `$client->files` | `$client->beta->files` |

PHP keeps its beta classes in `Anthropic\Beta`. This team uses no beta features, so its services call `client.files`, `client.Files` and `$client->files`.